When the upstream system that generates a set of statements is out of scope for an agent, one design is to treat those statements as untrusted and split the work into isolated tiers. Anthropic's anthropics/financial-services repository does this with three of them: `statement-reader` comes first in the list, `reconciler` / Orchestrator second, and `flagger` third. This three-tier isolation is the security arrangement of the Statement Auditor managed-agent template (`statement-auditor`), which audits LP (limited partner) statements before distribution.